**Keeping the bearer SVID off the node's disk**

A pod federating with the Claude API through SPIRE has to pass its bearer token from the container that fetches it to the container that uses it. Holding the token in memory keeps it off the node's disk, and a shared `emptyDir` volume set to `medium: Memory` achieves that. Both containers mount it at `/var/run/secrets/anthropic.com`, and the application finds the token through the variable below. The fetching container, which also has the host's SPIRE Agent socket mounted, is the spiffe-helper sidecar.

```text
ANTHROPIC_IDENTITY_TOKEN_FILE=/var/run/secrets/anthropic.com/token
```